Where does a Go client find its Claude API key when the code never mentions one? The Anthropic Go SDK looks it up in the environment, under the variable `ANTHROPIC_API_KEY`, by way of `os.LookupEnv("ANTHROPIC_API_KEY")`. That default makes a call to `anthropic.NewClient()` with empty parentheses sufficient. A program that holds its key elsewhere supplies it explicitly through `option.WithAPIKey`.

```go
// Key read from ANTHROPIC_API_KEY
fromEnv := anthropic.NewClient()

// Key given in code
explicit := anthropic.NewClient(
	option.WithAPIKey("my-anthropic-api-key"),
)
```